**Q: I'm adapting the S&P Global equity research tear sheet to our firm's Word template. What table font sizes and row heights does it use, and what sits in the middle of the page?**

A: The formatting notes in the equity research reference of the S&P Global tear-sheet skill set the Financial Summary table in 8pt text (size: 16) with a row height of 240 DXA, which the skill describes as the tightest spacing of any template. The Valuation Snapshot (trailing and forward multiples) and Consensus Estimates (what the Street expects) use 8.5pt text and occupy the visual center of the page. The reason given for that placement is that analysts scan those two first.